To block inappropriate or harmful content in a product that minors use directly and that is built on Anthropic's API(s), an organization can add content moderation and filtering. To identify potential issues and address them, it can add monitoring and reporting mechanisms. Anthropic's Guidelines for Organizations Serving Minors suggest both measures, among other examples, as safety features that the organization itself implements.